**Q: How do I manage inbound block rules for just one extension in Zoom Phone? I found an operation ID with "Extensiont" in it and wasn't sure I had copied it properly.**

The Zoom Phone API uses one path for an extension's inbound block rules, `/phone/extension/{extensionId}/inbound_blocked/rules`. GET lists the rules, POST adds a rule and DELETE deletes a rule.

Your copy is probably fine. In the Phone reference of the partner-built Zoom plugin for Claude (anthropics/knowledge-work-plugins), the add and delete IDs are spelled "Extensiont", while the list ID is spelled "Extension":

```
GET     ListExtensionLevelInboundBlockRules
POST    AddExtensiontLevelInboundBlockRules
DELETE  DeleteExtensiontLevelInboundBlockRules
```

All three operations belong to the Inbound Blocked List tag.